**Q: The Claude app wants `users:read.email`. I take it that means it matches everyone's email and links their Claude accounts automatically, so our staff can skip setup?**

That's not what the scope does. `users:read.email` allows the Claude Slack app to read the email address on a member's Slack profile. Claude uses it for checks, for example looking at the email domain when the member connects their Claude account. The scope doesn't connect any accounts. Each member who wants to link a Claude account still has to run the Connect step in Slack.